**`--yes` as the send switch of the replay probe**

`--yes` gives `drop_block_probe.py` permission to contact the Claude API. The script, written in Python, resends captured conversations to test preserved thinking, the check that binds thinking blocks to their conversation on models such as Claude Fable 5.2 and Claude Haiku 5.5. Without the flag no request leaves the machine, and a bare invocation prints the plan and stops. Even the free token-counting pass carries the flag:

```text
python3 shared/preserved-thinking-migration/drop_block_probe.py captures/ --yes --count-tokens --mode error
```